Hana runs a catering business and left a half-written supplier bill in Xero, unapproved. She asks whether it will count in this month's close. If it is still a draft, it won't. In the Xero reference of the month-end-prep skill in Anthropic's Small Business plugin, a document's `status` is `AUTHORISED` (approved, unpaid), `PAID`, `DRAFT` or `VOIDED`, and drafts are excluded from the close.

Other key fields that Claude reads include `contact.name` (the supplier or customer), `total` (compared to the bank line amount when matching), `account_code` (the GL account on each line item), `line_item_cardinality` (lines on the document, where above 1 means a split), `has_attachments` (present only when `include_line_items=true`), and, on bank lines, `is_reconciled` (whether the line has been matched to a document).